**Q: I've used worktrees for ages to keep parallel Claude Code sessions from sharing one checkout. Do I need to set them up for project threads?**

Not for cloud threads. A worktree gives each local Claude Code session a separate working copy of a repository, which is the purpose it has served in your setup. Cloud threads in a Claude Code project (public beta) get that separation another way: every thread clones its repositories into a cloud sandbox of its own and does its work on its own branch. One caution about those sandboxes is that a thread whose sandbox can't be resumed continues from a fresh clone, so ask Claude to commit and push in-progress work on long tasks.